**Replacing a token you paste in every morning**

Each morning, site reliability engineer Ingrid generates a short-lived token and pastes it into the config of an internal tool so that Claude Code can reach it.

A `headersHelper` removes that chore. It is a setting on a Model Context Protocol (MCP) server: a command that Claude Code runs when connecting, merging the output into the headers it sends. It fits authentication such as Kerberos, short-lived tokens or internal SSO. The command can be a script:

```json
{
  "mcpServers": {
    "internal-api": {
      "type": "http",
      "url": "https://mcp.internal.example.com",
      "headersHelper": "/opt/bin/get-mcp-auth-headers.sh"
    }
  }
}
```

It can also be written inline:

```json
"headersHelper": "echo '{\"Authorization\": \"Bearer '\"$(get-token)\"'\"}'"
```

Dynamic headers override static `headers` with the same name, so if Ingrid leaves her old pasted `Authorization` value in place, the helper's value is the one sent.